Anthropic's official client SDKs simplify integration with the Claude API. They manage headers automatically, sending authentication, `anthropic-version` and `content-type` on the developer's behalf. Requests and responses are handled in a type-safe way, and retry logic and error handling are built in. The SDKs also support streaming and take care of request timeouts and connection management. One header stays manual: `anthropic-workspace-id`, needed with a Developer API key scoped to the organization.